**Briefing: the Stack Internal plugin in the Claude marketplace**

Stack Internal is a plugin offered through the Claude marketplace on claude.com. Its maker is Stack Exchange, Inc., and the listing sums up the plugin in a three-word tagline, "Access trusted knowledge". The marketplace files it under the category Reference docs, and the listing carries an "Add to Claude" button.

**Developer tier.** The listing shows a field called developer tier, and for Stack Internal the value is Verified. Anthropic's marketplace defines that label in one sentence: "Verified plugins come from developers whose identity Anthropic has verified." The label is therefore a statement about who built the plugin. In this case it means that Anthropic has verified the identity of the developer behind Stack Internal, which the listing names as Stack Exchange, Inc.

**Connections.** Two MCP (Model Context Protocol) connections appear on the listing under the heading "What's included". Each has its own name and its own host address:

- Stack Internal MCP EU connects to `mcp.eu.stackinternal.com`.
- Stack Internal MCP US connects to `mcp.stackinternal.com`.

Both addresses belong to the `stackinternal.com` domain. They differ in one segment: the EU connection's address has `eu` between `mcp` and the domain name, while the US connection's address has no regional segment at all.